Two days after a game studio submitted its first plugin to Anthropic's directory, the producer postponed the tool that the plugin supports. The submission is still in review and has never been published. Aiko, the studio's tools engineer, wants to be sure nothing appears in the directory before the studio is ready.

The control for this stage is **Withdraw submission** in the developer portal. Aiko opens the plugin from **Submissions** at claude.ai/directory/manage and finds the control either in the page header or on the **Settings** tab. Once she selects it, the submission leaves her list, drops out of scanning and review, and nothing is published.

The withdrawn submission still counts toward the limit of 10 submissions per 24 hours. When the studio is ready, submitting the same repository and path reopens it.